Two administrators at a regional meetup trade notes. Omar owns the Team organization at an architecture firm, and his staff could hand tasks to Claude from day one without him touching a setting. Beth is an Owner at a clinic network whose organization has enabled HIPAA, and her staff found that the same ability was missing.

Both are seeing the defaults for Claude Cowork on Team and Enterprise plans. Cowork is on by default, and organization owners can manually disable it, so Omar needs to act only if he wants it off. The exception is organizations that have enabled HIPAA, where Cowork is off by default. If Beth wants her staff to have it, she turns on Cowork as an Owner in Organization settings > Cowork (claude.ai/admin-settings/cowork).